`ephemeral = true` is the setting to put on any Terraform variable that carries a secret into the Anthropic provider (beta):

```hcl
variable "secret_value" {
  type      = string
  ephemeral = true
}
```

Assign that variable to the resource's write-only argument, the one whose name ends in `_wo`, and also set the matching argument ending in `_wo_version`. When the secret is replaced later, change the `_wo_version` value so that the provider sends the new one. Exact argument names are on each resource's Terraform Registry page, and Terraform 1.11 or later is needed.